Token cost is one consideration with `input_examples`, the optional sample inputs on a Claude API tool definition. Since the examples go into the prompt with the tool schema, every entry adds input tokens. An example made of a few flat values, like `{"location": "Tokyo, Japan", "unit": "celsius"}`, adds about 100. One that contains nested objects adds about 200. These figures are approximate and apply per example.